On a weekend trip, a truck mechanic with a Claude Pro plan asks the Claude app on his iPhone, "Find good restaurants near me that are open now." A prompt appears in response, and he isn't sure what to tap.

For features that require permissions, such as location or calendar access, Claude for iOS requests permission contextually, meaning in connection with the request that needs it. The prompt comes with a clear explanation of why the access is needed. He approves or refuses the action with one of three options:

- Allow once
- Always allow
- Don't allow

For this one dinner search he picks Allow once, and Claude can suggest places based on his location. Had he been a member of a Team or Enterprise plan, the location tool would not be accessible to him at this time.